Microsoft Foundry (hosted on Anthropic), the Claude API, and both the Anthropic-managed and Google-managed versions of Claude Models on Google Cloud offer progress updates on the same nine models. Progress updates are the short notes that Claude writes between tool calls, and they are in beta on the Messages API. The models are Claude Fable 5.2, Fable 5.1, Fable 5, Mythos 5.2, Mythos 5.1, Opus 5.6, Opus 5.5, Sonnet 5.6 and Sonnet 5.5.